**client.beta.environments.create and client.beta.agents.create**

These two Python SDK methods build the pieces of a Claude Managed Agents (beta) session. `client.beta.environments.create` takes a `name` and a `config` and defines the container the agent runs in. `client.beta.agents.create` takes `name`, `model`, `system` and `tools`, and returns an object whose `id` starts with `agent_`.

```python
environment = client.beta.environments.create(
    name="shopping-demo",
    config={"type": "cloud", "networking": {"type": "limited"}},
)
agent = client.beta.agents.create(
    name="Personal Shopper",
    model="claude-sonnet-4-6",
    system="You are a personal shopping assistant for a retail brand.",
    tools=[
        {
            "type": "agent_toolset_20260401",
            "default_config": {
                "enabled": True,
                "permission_policy": {"type": "always_allow"},
            },
        }
    ],
)
print(agent.id)  # agent_01...
```